**Conversation history on Claude Team and Enterprise plans**

Claude Team and Enterprise plans maintain a user's prompts and conversations in the product. The purpose is conversation history: because chats are kept, a person using either plan can see earlier conversations inside the product. A user can delete a chat to take it out of that visible history. Separately from what appears in the product, Anthropic also retains data in its backend systems.